**I'm drafting a ticket for our org owner. What should it ask for, and in what order?**

*Goal: Claude off by default in Slack.*

An organization owner handles three of the four steps. List them like this:

1. If Claude Tag read-only mode is on, turn it off.
2. Turn off **Enable Claude Tag in Slack** on the Slack page of Claude Tag settings in claude.ai.
3. Turn on read-only mode, which stops people from turning Claude on by hand.

The fourth step is your audit of channels and workspaces with the Claude Tag API (beta, Claude Enterprise organizations only). Run the procedure once, and hold the ticket until Claude is on in every approved channel, since these steps turn Claude off in channels that are in use.